**Expressing a $25 limit on a deployment**

A $25 limit on an agent deployment in the Claude Managed Agents beta is written as `"2500"`, because the figure counts cents and is given as a string rather than a number. By the same rule, `"500"` stands for $5. The string is the `amount` inside `max_list_cost`, next to `currency`, and the whole object is the deployment's `budget`:

```json
{
  "budget": {
    "max_list_cost": {"amount": "2500", "currency": "USD"},
    "type": "limit"
  }
}
```